So that no negotiation is influenced by other deals, the health insurer Curative gives its contracting agent a single provider per run, with most runs on Claude Opus. The agent carries each deal from first contact to a signed contract, whether the lead is inbound or outbound. It does not work alone, since a set of smaller agents answers its questions, checks its messages, reviews its rates and sends non-standard pricing up to humans. Curative calls this agent Gwen.